**Worked example: one developer's migration to Claude Code**

Priya works on macOS and has three MCP (Model Context Protocol) servers in Claude Desktop, named `notes-db`, `server` and `Team Wiki`. Her Claude Code setup already contains a server called `server`. She runs the importer, which is available on macOS and WSL only, and selects all three in its dialog:

```bash
claude mcp add-from-claude-desktop
```

Each server meets a different outcome.

- `notes-db` contains only letters and a hyphen, and nothing else has that name, so it arrives as `notes-db`.
- `server` is a valid name but is already taken, so the imported copy gets a numerical suffix, such as `server_1`.
- `Team Wiki` has a space. Claude Desktop accepted that, but `claude mcp` commands allow only letters, numbers, hyphens and underscores. Claude Code reports the name and skips the server, and the other two imports still complete.

Priya next wants Google Calendar. She adds the URL of the Anthropic-hosted connector with `claude mcp add` under the name `calendar`, tries to sign in, and sees `is Anthropic-hosted and doesn't support local OAuth`. A connector is an MCP server added in claude.ai, and the Anthropic-hosted Google Calendar, Gmail and Microsoft 365 connectors have to be connected there. Declaring the URL in `.mcp.json` would end in the same message. She removes her entry:

```bash
claude mcp remove calendar
```

She then connects Google Calendar at claude.ai/customize/connectors. Her Claude Code session uses a claude.ai subscription login, so the connector appears automatically.